**I cloned anthropics/claude-quickstarts and I'm playing with the spreadsheet analyst in `managed-agents/assistant-ui`. I'd like another UI piece alongside the thread. I assume the files in `components/assistant-ui/` are the quickstart's own source, so I just hand-write it there?**

That assumption is mistaken. Those files are assistant-ui's copy-in components, third-party code that the Claude Managed Agents assistant-ui quickstart added the way any assistant-ui app adds them:

```
npx assistant-ui@latest add thread thread-list ...
```

The quickstart's `components/NOTICE.md` says to regenerate or extend them with that command rather than treat them as the quickstart's source. The same advice covers the other copied-in paths: `components/ui/`, `components/icons/`, `hooks/` and `lib/utils.ts`.